**Choosing a Use of the Financial Advisors Plugin: A Decision Guide**

Financial Advisors, a plugin found on the Claude marketplace at claude.com/marketplace/plugins/financial-advisors, works with Claude and Claude Code. Its stated purpose is to help advisors with meeting prep, follow-up and briefs, drawing on the tools they already use. The situations below match four of its uses, each with the example prompt from the plugin's listing. Client names in the prompts are samples.

**If a client review is coming up,** the matching use is Pre-Meeting Prep. The example request names the time and the client: "Prep me for my 2pm review with the Nguyen family".

**If a meeting has ended and needs to be written up,** Post-Meeting Follow-Up applies. Its example covers both the recap email and the notes for the CRM, the customer relationship management system where client records are kept: "Draft the recap email and CRM notes from today's meeting with Sarah Chen".

**If the question is which portfolios have moved off target,** an advisor turns to Portfolio Rebalance Review. A target allocation is the intended mix of investments in a portfolio, and the example asks about departures from it over a quarter: "Show me which households have drifted from their target allocation this quarter".

**If a client email is ready but unsent,** Compliance Check is the relevant use. The example asks for the review to happen first: "Review this client email for compliance issues before I send it".

The first two examples are each tied to a specific meeting, the third looks across households, and the fourth concerns a single email.